**Q: I'm new to the equity-research plugin in Anthropic's financial-services repo. Is there a command for refreshing a model, and what do I type after it?**

Yes, the slash command is `model-update`. It belongs to the equity-research vertical plugin in the GitHub repository anthropics/financial-services, and it is defined in `plugins/vertical-plugins/equity-research/commands/model-update.md`. Vertical plugins in that repository bundle skills, slash commands and data connectors by financial-services vertical. The argument is a company ticker, as the top of the command file shows:

```
---
description: Update a financial model with new data
argument-hint: "[company ticker]"
---
```

So the command's stated purpose is "Update a financial model with new data", and the hint `[company ticker]` tells you to follow the command with the ticker of the company whose model you want to update.